Nadia maintains a Java pipeline that summarizes customer interviews with Claude. Each asynchronous reply triggers a callback that writes to a slow database and waits for the write to finish. With many interviews in progress, her submitting thread sometimes ends up doing that waiting itself.

Her fix is the `completionExecutor` client option, which the Anthropic Java SDK added in version 3.12.0 (2026-11-20). From that release, async requests and callbacks chained onto their futures ran by default on a dedicated pool of up to 64 threads. Once all 64 are busy, work runs in the thread that submits it, which can be the thread that made the call. Callbacks that block are the case the option is meant for: Nadia creates an executor suited to her database writes and passes it with `completionExecutor`, so the async work runs there in place of the default pool.